**Decoding `verifier_key` in the Access Transparency transparency log**

`verifier_key` is a C2SP note-verifier string, `<origin>+<key_hash>+<base64 key>`, listed for each key of the Compliance API's Access Transparency transparency log (beta). Its base64 part decodes to a type identifier followed by the DER-encoded public key. For `ecdsa_p256_sha256` the identifier is the byte `0x02`. For `ml_dsa_65` it is the byte `0xff` followed by the text `axt.anthropic.com/ml-dsa-65`. Any tlog-tiles tooling that supports ECDSA note keys accepts the ECDSA string, and the Go module `github.com/transparency-dev/formats` is one example.